**Q: The Python SDK throws `ValueError` when I set `max_tokens` to 32000 without streaming. Is this a Claude API limit?**

No. The Claude API has no such rule; the SDK itself is refusing. Five SDKs reject a non-streaming request when the value is over 21,333:

| SDK | Field | Raises |
| --- | --- | --- |
| Python | `max_tokens` | `ValueError` |
| TypeScript | `max_tokens` | `AnthropicError` |
| Ruby | `max_tokens` | `ArgumentError` |
| Go | `MaxTokens` | An error |
| Rust | `max_tokens` | An error |

The C#, Java and PHP SDKs and the CLI never refuse for the models in the Claude models list. There, nothing is raised and the request runs until its timeout.

In Python, either keep `max_tokens` at 21,333 or lower, or stream the request. You can still get one complete message from a stream.